**Worked example: an AWS KMS key for one customer (Claude API, beta)**

A company serves a customer who is represented in the Claude API by the user profile `uprof_01SDCCSbTxrXDpWc1phhtcfK`. The customer's encryption key is in AWS KMS. The company registers it with the beta Create External Key endpoint and binds it to the profile:

```bash
curl https://api.anthropic.com/v1/organizations/external_keys \
    -H 'Content-Type: application/json' \
    -H 'anthropic-version: 2026-10-21' \
    -H "Authorization: Bearer $ANTHROPIC_API_KEY" \
    -d '{
          "provider_config": {
            "kms_arn": "arn:aws:kms:us-east-1:111122223333:key/abcd1234-5678-90ab-cdef-000011112222",
            "type": "aws"
          },
          "user_profile_id": "uprof_01SDCCSbTxrXDpWc1phhtcfK"
        }'
```

The 200 response is a `BetaExternalKey` object. An excerpt:

```json
{
  "id": "ekey_01SDCCSbTxrXDpWc1phhtcfK",
  "geo": "us",
  "provider_config": {
    "kms_arn": "arn:aws:kms:us-east-1:111122223333:key/abcd1234-5678-90ab-cdef-000011112222",
    "type": "aws",
    "region": "us-east-1",
    "role_arn": "arn:aws:iam::111122223333:role/anthropic-cmek"
  },
  "type": "external_key",
  "user_profile_id": "uprof_01SDCCSbTxrXDpWc1phhtcfK"
}
```

Three details stand out. First, the returned AWS `provider_config` holds `region` and `role_arn` alongside the `kms_arn` and `type` that were sent. Second, `id` carries the `ekey_` prefix; code that stores it should allow for Claude Platform on AWS, where the identifier can be an AWS KMS key's ARN. Third, `user_profile_id` confirms the binding, whereas an unbound key would show null there.

The full object also includes `attachment`, `created_at`, `updated_at` and `display_name`. Because of the binding, this key can be attached only to a Workspace that has the user profile `uprof_01SDCCSbTxrXDpWc1phhtcfK`, and the company cannot rebind it to a different profile later.